**A skill that disappeared after an update**

Leila, a technical writer, named a Claude Code skill folder `<release-notes>` so that it would stand out in her file list. After she updated, the skill was no longer offered. A colleague lost a custom command whose file name, pasted from a chat message, carried an invisible character.

Claude Code 2.1.299 (October 14, 2026) changed skill and command loading. A skill or command is not offered until it is renamed if its file or folder name contains any of these:

- hidden characters
- direction-changing characters
- blank-like characters
- `<` or `>`

Leila's fix is to rename the folder to `release-notes`, and her colleague should retype the file name without the invisible character. A `name:` field that contains such characters is ignored, so the angle brackets won't take effect there either.